**Q: New admin here. Our Claude Desktop allowlist is already on. How do I approve an extension, and how do I take one back off?**

As an Owner or Primary Owner of a Team or Enterprise plan, you manage the desktop extension allowlist from one place. To approve an extension:

1. Go to Organization settings > Connectors and select the "Desktop" tab.
2. Click "Browse extensions" to see the available extensions.
3. Select the one you want.
4. Click "Add to your team".

The extension then appears in your allowlist. To withdraw approval, click the "..." button for that extension and choose "Remove from allowlist."